Checking a skill or plugin for possible security concerns at the time it is uploaded is something a Claude Enterprise organization can allow through custom roles, the permission sets that define which features members can access. The ability to run that scan is its own entry in the list of capabilities, under the name Skill and plugin security scanning.